Whether to spell out the thinking setting or omit it makes no difference, to behavior or to caching, when the Claude model already thinks by default, as Claude Fable 5.2 and Claude Sonnet 5.5 do. On those models a Claude Messages API request with no `thinking` field gets adaptive thinking, and the explicit form below is treated identically:

```json
{"thinking": {"type": "adaptive"}}
```